**Q: New to Linear's API here. How do I make a label that belongs to the whole workspace instead of a single team, and how do I group labels together?**

Both are controlled by inputs of the same mutation in the Linear GraphQL API:

```
issueLabelCreate(input: {name, color, teamId, parentId, description})
```

As the linear-api skill reference in Anthropic's claude-tag-plugins repository explains, a null `teamId` produces a workspace label, while `parentId` is the input used for label groups. To see what already exists, run `issueLabels(filter, first)`. It lists workspace labels, and it returns team-scoped labels if you give it a `team` filter. A single label is fetched with `issueLabel(id)`.